`<frontend_aesthetics>` is the tag around a short prompt snippet for frontend work with Claude Opus 4.8. It lists generic design habits to avoid and names what to use in their place. The snippet pairs well with the two approaches for design variety: specifying a concrete alternative, and having the model propose options before building.

```text
<frontend_aesthetics>
NEVER use generic AI-generated aesthetics like overused font families (Inter, Roboto, Arial, system fonts), cliched color schemes (particularly purple gradients on white or dark backgrounds), predictable layouts and component patterns, and cookie-cutter design that lacks context-specific character. Use unique fonts, cohesive colors and themes, and animations for effects and micro-interactions.
</frontend_aesthetics>
```